A team building a release-management bot has an agent that kicks off deploys lasting several minutes, and the bot goes silent until each one finishes. Their customers buy Claude through different channels, so the lead wants to know where a fix is offered and how mature it is.

Async tools in Claude Managed Agents fit the problem: the agent keeps working and answers messages while its tool calls run. The feature is offered on three platforms, which are the Claude API, Claude Models on Google Cloud (Anthropic managed), and Claude Platform on AWS. Its status is beta on all three, on select models.

To turn it on, the team sends the beta header `managed-agents-2026-04-01` and sets `async_tools` when creating the session:

```json
{"async_tools": {"type": "enabled"}}
```

The setting covers that one session.